**`stop_details` at `schema_enforcement_failed`**

`stop_details` carries no value when a Claude API response stops with `schema_enforcement_failed`, the structured outputs stop reason that models later than Claude 5.5 use for output that doesn't match its schema. The field is `null`, which appears as `None` in Python, `nil` in Ruby and `Optional.empty()` in Java. For streamed responses, the stop reason itself arrives in the `message_delta` event.